"Explain a variance" is a Claude Academy use case in the Finance category, built on Claude Cowork and listed at about 10 minutes. In this workflow, Cowork takes a finance team's actuals for the month and writes the variance narrative from them. It compares the actuals with the prior period and with the budget, then explains which lines moved and why they moved. The result is a draft of the month-end commentary that goes to the monthly review.